**Sizing exercise: short-lived SPIFFE JWT-SVIDs and the Claude API**

A team runs SPIRE and wants its services to reach the Claude API without API keys. Workload Identity Federation supports this. SPIFFE JWT-SVIDs are accepted from SPIRE, from Idira Secure Workload Access, or from any other conformant issuer, and each one is exchanged for a short-lived Anthropic access token. The team's federation rule, which maps matching JWTs to a service account, keeps the default `token_lifetime_seconds` of 3,600. How long will the minted tokens live?

Anthropic takes the lesser of the rule's `token_lifetime_seconds` and twice the time the presented JWT has left, and never goes below 60 seconds.

| Time left on the JWT-SVID | Doubled | Minted lifetime |
|---|---|---|
| 2,400 s | 4,800 s | 3,600 s, set by the rule |
| 300 s | 600 s | 600 s, set by the JWT |
| 20 s | 40 s | 60 s, the minimum |

In the second and third rows, a larger `token_lifetime_seconds` would change nothing. The JWT-based bound is there to keep an Anthropic token from outliving the upstream identity behind it by more than a small margin.

The result sets a rotation requirement when the JWTs carry a `jti` claim, since such tokens are single-use by default and a repeat fails as `jti_reused`. Suppose the services read their JWT from the file named in `ANTHROPIC_IDENTITY_TOKEN_FILE` and typically land in the second row. The Anthropic SDK first tries to refresh 120 seconds before expiry, which is 480 seconds after the exchange, so the file needs a new token before then. Rotating well within the 600-second lifetime achieves that. A service that fetches tokens from its identity provider itself has a different obligation: it mints a fresh JWT for every exchange.